# Design note: EFS storage on Google Cloud Storage

**Context.** A team runs a workspace on Claude Models on Google Cloud (Anthropic managed) and plans to turn on Enterprise Frontier Safeguards (EFS), which is in beta. The team will use a Google Cloud Storage bucket as its customer-owned storage, meaning a bucket in its own cloud account that holds the workspace's data.

**Scope of data.** This platform leaves nothing optional among these items. EFS needs the customer's bucket for Sealed Safety Data (prompts, responses, and model reasoning, encrypted in Anthropic's format). It also needs the bucket for Transcripts and for Safety Cases. A Transcript gives the team a readable copy of a prompt and response, and Safety Cases are items that the team reviews.

**Resources to create.** All of these live in the team's cloud account, and the team creates them:

- the Google Cloud Storage bucket
- an encryption key, which encrypts the bucket
- custom roles
- grants to Anthropic's accounts, which are what give Anthropic access

**Cost.** The budget line belongs under the cloud provider. Anthropic charges nothing for customer-owned storage, while the provider invoices key operations, reads, writes, stored data, and any applicable network transfer.

**Exit path.** The team can withdraw Anthropic's access. The procedure is called "Stop using your bucket", and its steps have to be followed in order. Sealed Safety Data is the category that ties access to availability: after access is removed, requests in the affected workspace may be refused until it is restored.